A team that sends the same cached prompt prefix from two workspaces sees different boundaries depending on the platform that serves Claude. On Amazon Bedrock and on Claude Models on Google Cloud (Google managed), the organization is the only boundary for prompt caching. On Microsoft Foundry, Claude Platform on AWS, and the Claude API, an entry written in one workspace is not available to the other, so both workspaces have to build a cache. That narrower boundary is workspace isolation.